**`/v1/messages` accepts customer tokens, so a request that runs code is covered too, isn't it?**

Not when the code execution is billable. In Claude Platform Linked billing (Claude Platform OAuth, beta), a customer's OAuth access token does work on `/v1/messages`, but requests that use billable code execution can't bill a customer. They belong with the requests that you pay for, so send them as your operator service account and keep the customer's access token off them. If your product mixes both kinds of traffic, choose the credential per request: the customer's token for calls that can bill the customer, and the operator service account whenever billable code execution is involved.